Before starting deep debugging of a Zoom Video SDK integration on Linux, a developer can run a short preflight pass over the basics. Anthropic's knowledge-work-plugins repository on GitHub holds a document for this at `partner-built/zoom-plugin/skills/video-sdk/linux/RUNBOOK.md`, inside the partner-built Zoom plugin for Claude. The skill is entered through `SKILL.md`, so this extra file is only a recommended operational convention and the skill does not require it. Its title is the Video SDK Linux 5-Minute Preflight Runbook.